**Nobody has reported an Auto mode warning, so our gateway must be returning the provider's verdicts, right?**

Silence doesn't prove that. In Claude Desktop on an LLM gateway, users see nothing and work continues when the `tool_use` IDs are rewritten, or when the provider answers that it couldn't run the review this time. Claude Code's built-in safety check reviews those actions until it ends on February 16, 2027.

Claude Desktop 18.57950.2 and later treat two situations differently. Where the provider refused to judge a call or found the conversation too long, Claude Code refuses an edit or a file command such as `touch` in the working directories, and it asks no one.